One of the roles that Anthropic uses on a customer-held Enterprise Frontier Safeguards (EFS) bucket in Amazon S3 can fetch and list retained data but cannot write or delete anything. It retrieves objects and earlier versions (`s3:GetObject`, `s3:GetObjectVersion`) and lists them (`s3:ListBucket`, `s3:ListBucketVersions`) within `slab/`, `media/` and `slab-manifest/`, plus the same folders beneath `safeguards-data/`. Its single KMS permission, `kms:Decrypt`, works only when `kms:ViaService` is S3. This is the read role, and Terraform names its policy `anthropic-read`.